To keep the first reply snappy, the maker of a SQL-tutoring app plans a small script that starts spare containers ahead of time and hands them to arriving students. The app uses Claude Managed Agents (beta) with self-hosted sandboxes on Amazon EKS.

The script is unnecessary if the sandboxes come from Anthropic's `cma-sandboxes` Helm chart. The chart maintains a warm pool, meaning pods held ready for new sessions. The pool has two pods by default, and the `sandbox.warmPoolSize` setting controls that number.

One platform is excluded. On Google Kubernetes Engine (GKE), the chart doesn't keep these ready pods. If the tutoring app moved from EKS to GKE, it could no longer count on the warm pool, while EKS and other non-GKE clusters have it.